`AsAny()` is the method on a streamed Claude Managed Agents event that exposes its concrete type in the Anthropic Go SDK (beta namespace). Used as the subject of a Go type switch, it lets each `case` work with the fields of one specific event, such as `Content` on an agent message or `Name` on a tool use.

```go
current := stream.Current()
switch event := current.AsAny().(type) {
case anthropic.BetaManagedAgentsAgentMessageEvent:
    for _, block := range event.Content {
        fmt.Print(block.Text)
    }
case anthropic.BetaManagedAgentsAgentToolUseEvent:
    fmt.Printf("\n[Using tool: %s]\n", event.Name)
}
```

The cases name the event types without a pointer.